`cached` is a status that an MCP server can show in Claude Code. A server with this status connects at the moment an `mcp_tool` hook, a hook that calls a tool on an MCP server, makes its call. The hook fails if the server isn't connected at that point. Because the hook doesn't start an OAuth flow, authenticate the server from `/mcp` beforehand.